An infrastructure developer, Olu, wants Claude sessions to inspect role policies and roll out stack templates in his team's AWS account. His draft change lets sessions call the permission services and the stack service under the shared cloud identity.

His team uses Claude Code's self-hosted Agent Proxy, where an entry with `identity: aws_credentials` sends sessions' calls as the proxy's own AWS identity to the hosts in its `allowed_hosts` field. Olu's additions don't belong there. Identity services, such as STS and IAM, must be kept out of the `allowed_hosts` of any `aws_credentials` or `gcp_access_token` entry, and so must AWS CloudFormation. Calls through these entries could let sessions get cloud credentials that work outside the proxy.

Setting the `SELF_HOSTED_AGENT_PROXY_BLOCK_DANGEROUS_CLOUD_CALLS` environment variable, which adds best-effort blocks, doesn't lift this rule. Olu removes STS, IAM, and CloudFormation from his draft.